**Briefing: credentials in the MongoDB cookbook's self-hosted sandbox**

**Subject.** The Docker sandbox behind Path B of the MongoDB Atlas cookbook for Claude Managed Agents, in the anthropics/claude-cookbooks repository.

**One Anthropic credential.** An org API key appears nowhere in this setup. The environment key is the only Anthropic credential, and the host poller, `ant beta:worker poll`, uses it to claim work.

**How it enters the container.** For each work item the poller sets `ANTHROPIC_WORK_ID`, `ANTHROPIC_ENVIRONMENT_ID`, `ANTHROPIC_SESSION_ID` and `ANTHROPIC_ENVIRONMENT_KEY`, then runs `on-work.sh`. That script reads the variables, drains the work JSON on stdin, and execs a foreground `--rm` container for the session. A duplicate item for a live session is a no-op.

**Two names for the same key.** The container receives the environment key twice:

- As `ANTHROPIC_ENVIRONMENT_KEY`, it authorizes the per-session calls, which are the event stream, the lease heartbeat and the force-stop.
- As `ANTHROPIC_AUTH_TOKEN`, it serves the CLI's skill-download client. That client resolves `ANTHROPIC_API_KEY` or `ANTHROPIC_AUTH_TOKEN` only, and it does not resolve `ANTHROPIC_ENVIRONMENT_KEY`. If the second name is left out, skills silently fail to download.

**The database secret.** `MONGO_URI`, the MongoDB connection string, belongs to the user rather than to Anthropic. The sandbox's README states that, because the user builds and runs the container, the URI is a normal environment variable that reaches neither the control plane nor the session event history. The README contrasts this with a cloud sandbox, which has no env-var or vault channel for a database secret. In that case the credential stays host-side behind a custom tool.